Wen, a game developer, writes a small launcher script for Claude Code's Remote Control. Wanting to be explicit about isolation, he tacks `--sandbox` onto the `claude remote-control` command and gets an error. He guesses that the opposite switch might be accepted, swaps it in, and gets a matching error. The two messages read:

```
--sandbox is not supported by claude remote-control
--no-sandbox is not supported by claude remote-control
```

Neither flag works with this command. `claude remote-control` supports no `--sandbox` option and no `--no-sandbox` option, so alternating between them only changes which message appears. Wen deletes the flag from his script and leaves the command without either one:

```
claude remote-control
```